CONTRIBUTING.md for the partner-built Zoom plugin (GitHub repository anthropics/knowledge-work-plugins) marks business logic and security practices as tasks requiring human review in contributions written with Claude or another AI assistant. Business logic is listed because it involves "Zoom-specific requirements and policies." Security practices are listed because they "Must be verified against official guidance." These are two of the four review areas that the guide names.